**Inviting and removing members and groups in a Zoom Team Chat channel**

Groups in a Zoom Team Chat channel are invited with POST and listed with GET on `/chat/channels/{channelId}/members/groups`, and a group is removed with DELETE on `/chat/channels/{channelId}/members/groups/{groupId}`. Removing one member takes `DELETE /chat/channels/{channelId}/members/{identifier}`. Listing, inviting and batch removing members use GET (`listUserLevelChannelMembers`), POST (`InviteUserLevelChannelMembers`) and DELETE (`batchRemoveChannelMembers`) on `/chat/channels/{channelId}/members`. All of these endpoints fall under the Chat Channels tag of the Zoom Team Chat API, according to the Team Chat reference of the Zoom plugin in anthropics/knowledge-work-plugins.